**What shape are the items from `get_session_messages()`? Do I need to learn a new message format?**

Mostly not. In the Claude Agent SDK for Python (v0.1.51 or later), `get_session_messages()` reads a stored conversation and returns `SessionMessage` objects. Each one carries three things:

- `type`, which is either `"user"` or `"assistant"`
- `uuid`, the identifier of that message
- `message`, a dict in the same shape as the Anthropic Messages API, with `role` and `content`

If you already know the Messages API format, the `message` dict will look familiar.

```python
from claude_agent_sdk import get_session_messages

# DEMO_DIR is the project directory the session belongs to
for m in get_session_messages(session_id, directory=DEMO_DIR):
    print(m.type, m.uuid, m.message.get("content", []))
```